A developer is building an agent that cleans up messy sales spreadsheets by writing and running scripts. She needs an isolated place for those scripts to execute and has been sketching her own container setup, unsure whether she has to build it at all.

The answer on Claude Platform depends on how she builds. Such an isolated place is called a sandbox. With the Messages API, she brings her own sandbox, so the sketch would become real work. Claude Managed Agents, the prebuilt agent harness in which Anthropic runs the tool loop, gives two options: a Linux container hosted by Anthropic, or a self-hosted sandbox. If she wants to drop the container project, the Anthropic-hosted Linux container does that. If her team prefers to host the environment themselves, she can stay on Claude Managed Agents and use a self-hosted sandbox.